The wait limit for async tools on the Claude Messages API is something the application sets itself, since the API measures no timeout. It applies when Claude has ended its turn while calls answered with `status: "running"` are still open and the application is waiting for their results. The limit should be longer than the slowest tool takes. Once it passes, the application ends the running calls early, which is done by writing a `failed` result for each and stopping the work in its own code.